# Letter to a teammate joining the simulation agent project

Welcome. Our agent runs engineering simulations through a custom tool on the Claude Messages API, and each run takes minutes. We use async tools: we answer the call at once with `status: "running"`, declare the wait tool so that Claude can pause, and send the outcome later as a late result. No beta header of its own is needed.

Most of the platform still works for us. Prompt caching, thinking blocks in earlier responses, token counting, context editing, threshold compaction, structured outputs, mid-conversation tool changes and the advisor tool are supported. So is forced tool use, where the model and thinking setting allow it. Server-side fallback, `thread`, server tools, the MCP connector and programmatic tool calling come with limits, and calls of those last three can't be async. Compaction on demand and batch processing aren't available.

You will probably be asked about three things.

**"Can we batch the overnight sweeps?"** Not with this agent's requests. In a batch, a request that declares the wait tool or puts `status` on a tool result finishes as `errored`.

**"The JSON parsed, so why is the report empty?"** Claude can end its turn while a simulation is still going, so schema-valid output may be an interim answer. Our schema has a field saying whether the work has finished. Checking our own list of running calls before treating the response as final is the other valid approach.

**"Can I swap the advisor's model?"** Only for one that supports async tools. Any request with the wait tool, a running result or a late result returns a 400 error if the advisor's `model` lacks that support. We always declare the wait tool, so the rule covers every request we send.